**What files and charts do I end up with after running the sector-overview skill from Anthropic's market-researcher plugin?**

The deliverable specified by the sector-overview skill in anthropics/financial-services is a Word document or PowerPoint, plus an Excel appendix with detailed company data. The main document contains:

- market overview and sizing
- a competitive landscape map
- a company comparison table
- a valuation summary
- key charts showing market growth, share trends and valuation history

The skill's notes state that "Charts are essential" and name three types: a market size waterfall, a competitive positioning matrix and a valuation scatter plot.